The page object that `client.models.list()` returns in the Anthropic Python SDK is meant to be iterated directly. It auto-paginates, meaning it fetches further pages from the Claude Models API as the loop advances. Do not use `.data` when the goal is to go through all models.

```python
for m in client.models.list():
    print(m.id, m.max_input_tokens)
```